**`initial_events` on `sessions.create`**

`initial_events` is a parameter of `sessions.create` in the Claude Managed Agents beta (header `managed-agents-2026-04-01`). A non-empty list starts the agent loop in the call that creates the session, so the session is returned already moving toward `running`. Leaving the parameter out means two calls: one to create the session and a second to post a `user.message`. The Python SDK needs `anthropic>=0.118.0`. Here `agent` and `env` are an existing agent and environment:

```python
session = client.beta.sessions.create(
    agent=agent.id,
    environment_id=env.id,
    initial_events=[
        {
            "type": "user.message",
            "content": [{"type": "text", "text": "Plan a one-week unit on the water cycle."}],
        }
    ],
    betas=["managed-agents-2026-04-01"],
)
```